A legal operations manager is writing instructions for Claude that cover several kinds of document work, and her single file is growing long and tangled. Anthropic's article "How to create Skills" (November 19, 2025) offers its DOCX skill as a pattern. A skill is a set of custom instructions in a SKILL.md file, and the article names three strengths of this one.

First, it has a clear decision tree that routes Claude to the right workflow based on task type. Second, it uses progressive disclosure: the main file stays lean and references detailed implementation files, such as `ooxml.md`, only when they are needed. Third, it includes concrete good/bad examples for complex patterns like tracked changes. One pair changes "30 days" to "60 days", where the bad version replaces the entire sentence and the good version marks only what changed.